An MCP server whose address lies outside the RFC 1918 private ranges can't be reached through a default MCP tunnel install in Claude Enterprise, since those ranges are the only ones permitted until you allow another. The server also has to be reachable over IPv4, the only IP version that the tunnel's proxy uses for these connections. When the address falls in no allowed range, the proxy doesn't connect and writes `IP validation failed` to its log.